**A `403` when setting a marketplace default**

If a loop that sets default installation settings across marketplaces hits `403`, check whether it reached a member's personal marketplace, which the Claude Enterprise Plugins API does not allow to be updated this way. Organization-owned marketplaces accept the write whether their source is `manual` or they are synchronized, and the updated marketplace comes back in the response. To confirm a change later, don't look for events on individual plugins or for newer `updated_at` values, since neither is produced. Look for the single `marketplace_updated` event.